**Q: When ThoughtSpot's AI features use Claude, the customer's data has to leave Snowflake first, doesn't it?**

No, the models run against the data inside Snowflake. To power its AI features, ThoughtSpot, which makes an agentic analytics platform, uses Snowflake's inference API to run models like Claude directly against customers' data where it already lives in Snowflake. Anthropic's September 23, 2026 article on Claude Marketplace says this setup keeps four things inside one ecosystem: the data, the business context, the access controls and the AI. ThoughtSpot bought access to that inference API through Claude Marketplace.